**Q: My feature needs Claude to do more than one request can handle. What are the general approaches?**

When a task in a Claude application can't be finished in a single request, there are two strategies for it: workflows and agents. Both exist to handle complex, multi-step processes, and they differ in who decides the steps.

With a workflow, you lay out a predetermined series of calls to Claude aimed at one specific problem. With an agent, you hand Claude a goal and a set of tools, and Claude works out how to reach the goal using them. Pick between the two by asking how well you understand the task you are automating.